**Just curious: did Anthropic ever say why it revisits its terms, like with the April 2024 changes?**

It gave a general reason. In the Claude Help Center article on the Consumer Terms of Service changes effective April 15, 2024, Anthropic stated that it reviews its policies and terms to make sure it is providing the highest level of protection and clarity for its users. Protection and clarity were the two aims it named. Clarity showed up directly in that update: Anthropic reorganized and simplified the Terms of Service, with some help from Claude, and clarified its language on software updates, on open source software, and on Providers (which include its affiliates, licensors, distributors, and service providers) as third-party beneficiaries.